To receive a tool's input while Claude is still writing it, turn on eager input streaming in the tool definition. In the Claude TypeScript SDK, a tool with a Zod schema for the beta tool runner is built with `betaZodTool`, and from `@anthropic-ai/sdk` 0.136.0 the flag is one of that helper's options. Earlier releases need the flag spread onto the returned tool: `{ ...betaZodTool({...}), eager_input_streaming: true }`.

```typescript
import { betaZodTool } from "@anthropic-ai/sdk/helpers/beta/zod";
import { z } from "zod";

// SDK 0.136.0 and later
const getWeather = betaZodTool({
  name: "get_weather",
  description: "Look up the weather",
  eager_input_streaming: true,
  inputSchema: z.object({ location: z.string().describe("City name") }),
  run: async ({ location }) => `Sunny in ${location}`,
});
```